**Using several machines in one Claude Science conversation**

The number and kind of machines you want in one Claude Science chat decide how to connect them. Your own computer plus one machine attached through remote control can work together in a single chat, except in most chats moved from the old Claude Science app. Jobs spread across two or more servers or clusters in the same chat call for a different approach: connect over SSH, where Claude runs shell commands as you with no sandbox.